**Can the Claude Security plugin's attack surface reduction stage just send its gate patches to the upstream maintainers for me? It would save me a step.**

It isn't meant to. The Default Attack Surface Reduction stage of the plugin's attack-surface-analysis skill tells Claude to stop when it is about to contact upstream, file a report or publish anything externally, because the user does that. The gate patches, which make unused default-reachable code unreachable, are left under the stage's `gates/` for you. Two items on the stage's completion checklist back this up: "No network access occurred" and "Nothing was published, reported or sent to anyone on the user's behalf."